# Which Zoom sample app to read first: a decision guide

Five of Zoom's sample applications are listed by name in `build-zoom-team-chat-app`, the Team Chat reference skill of the partner-built Zoom plugin in Anthropic's knowledge-work-plugins repository. Each lives on GitHub under the `zoom` account. The choice depends on what you plan to build.

- **This is your first Team Chat chatbot.** Open the Chatbot Quickstart at github.com/zoom/chatbot-nodejs-quickstart. It is Zoom's official tutorial and the one the skill marks as the recommended start.
- **The bot should answer with an AI model.** The Claude Chatbot, `zoom/zoom-chatbot-claude-sample`, is an AI chatbot built with Anthropic Claude.
- **The bot searches for content and uses a database.** The Unsplash Chatbot, `zoom/unsplash-chatbot`, shows image search with a database.
- **The bot sends alerts on a schedule.** The ERP Chatbot, `zoom/zoom-erp-chatbot-sample`, combines Oracle ERP with scheduled alerts.
- **The app creates, reads, updates and deletes records.** Task Manager, `zoom/task-manager-sample`, is a full CRUD app.
- **None of these five matches.** The skill's Sample Applications Guide, `references/samples.md`, analyzes 10 official samples.

Once the integration is ready for production, the skill sends you to a different file, its Deployment Guide at `concepts/deployment.md`. That guide covers three subjects: setting up an Nginx reverse proxy, configuring the base path, and setting up the OAuth redirect URI.